Nobody on a home aquarium app's team can explain why questions about snails, heater wattage and driftwood never come up for fixing. Each topic fails one or two eval cases, yet every tuning round of the Claude-powered assistant goes back to water chemistry.

This is the long tail in eval hill-climbing, the Claude Platform loop of running a fixed eval and revising the app. Its per-round analyzer looks for the single behavior that most often costs the grade. That makes it worst-bucket-first, so a tail of many small buckets never reaches the front of the line.

The remedy is a one-shot breadth pass. When categorizing the failures shows a dozen dimensions, each with at most 2 failures and no coverage in the file being tuned, the team drafts minimal coverage for all of them in parallel and applies it at once.